# Design note: placing a gateway in front of an MCP Streamable HTTP server

**Scope.** This note covers an intermediary that forwards traffic to a Model Context Protocol (MCP) server speaking Streamable HTTP, revision 2026-07-28.

**Traffic shape.** All requests go to a single path, the MCP endpoint (a URL like `https://example.com/mcp`), and each one arrives as its own POST. The server picks the response style per request, so two consecutive calls may return differently: one as a single JSON object with `200 OK` and `application/json`, the next as a Server-Sent Events (SSE) stream scoped to that call.

**What is visible without the body.** The transport copies selected fields of the JSON-RPC body into HTTP headers. The stated purpose is to let load balancers, gateways and observability tooling route and inspect requests with no body parsing. A tool call shows headers such as these:

```http
MCP-Protocol-Version: 2026-07-28
Mcp-Method: tools/call
Mcp-Name: get_weather
```

`MCP-Protocol-Version` is required on every POST request to the endpoint, which makes the protocol version readable from the headers alone.

**Requests without the version header.** The header did not exist before protocol version `2025-06-18`, so older clients do not send it. The outcome depends on the server behind the gateway:

| Server policy | Request with no `MCP-Protocol-Version` |
| - | - |
| Supports clients earlier than `2025-06-18` | MAY be treated as version `2025-03-26` |
| Does not support them | MUST be rejected |

Routing rules keyed on the version header therefore need a defined path for header-less requests when the server accepts older clients.